**Q: Am I right that the On-Call Kit sets a higher bar for saying a closed incident is back than for saying one has calmed down?**

You are, and the asymmetry is deliberate. The ONCALL.md policy template in Anthropic's On-Call Kit puts it as "Promotions climb a ladder; demotions don't." To suggest that a stale (apparently abandoned) or closed incident is live again, Claude needs evidence newer than the verdict it would overturn. Claude's own earlier posts never count as activity, and neither does re-reading an unchanged status line, since otherwise its sweep would keep every zombie incident alive forever.

Treating an incident as quieter may rest on older evidence. The template's reasoning is that a wrong "quieter" is cheap to fix, while a wrong resurrection is the failure mode the ladder exists to prevent.